# Support reply: "My Go header options stopped doing anything"

**Question.** After upgrading the Anthropic Go SDK to the release for Claude API version `2026-10-21`, `option.WithHeaderDel("X-Api-Key")` no longer keeps my key off a call, and `option.WithHeader("X-Api-Key", otherKey)` seems to send two keys. What changed?

**Answer.** The SDK now sends the client's API key as `Authorization: Bearer <key>`, so options aimed at `X-Api-Key` no longer touch it. The fix depends on your goal.

*To use a different key for one call,* pass the key as a credential option. Setting `X-Api-Key` by hand adds a second key beside the client's, and both go out.

```go
client.Messages.New(ctx, params, option.WithAPIKey(otherKey))
```

Python, TypeScript, and PHP show the same two-key result. The Python replacement is `extra_headers={"Authorization": f"Bearer {other_key}"}`.

*To send a call without the key,* delete the header that now carries it:

```go
client.Messages.New(ctx, params, option.WithHeaderDel("Authorization"))
```

The equivalent old patterns elsewhere also stopped working: `extra_headers={"X-Api-Key": omit}` in Python, `'extraHeaders' => ['X-Api-Key' => null]` in PHP, and `extra_headers: {"x-api-key" => nil}` in Ruby. Each should target `Authorization` instead, spelled `"authorization"` in Ruby. PHP code that did this for a whole client removes the header in a middleware.

*To send only an authentication token,* do not rewrite the option at all. Removing `Authorization` would drop the token too. Delete the header-removal code and make the token the client's one credential. This advice applies to the Python, TypeScript, Go, PHP, and Ruby SDKs. Check your environment as well: when code passes no credential and both `ANTHROPIC_API_KEY` and `ANTHROPIC_AUTH_TOKEN` are set, the client picks the key.